A recipe app has parsed replies from the Claude API for a long time and tracks token consumption per request. Now that the company is routing traffic through Azure, a developer has budgeted a week to write an adapter for a different reply shape.

The adapter is unnecessary. Claude in Microsoft Foundry returns responses in the standard Claude API response format, and the `usage` object is included, so the existing parsing carries over. With Anthropic's Python SDK:

```python
import os
from anthropic import AnthropicFoundry

client = AnthropicFoundry(
    api_key=os.environ.get("ANTHROPIC_FOUNDRY_API_KEY"),
    resource="example-resource",
)

message = client.messages.create(
    model="claude-opus-5-6",
    max_tokens=1024,
    messages=[{"role": "user", "content": "Suggest a quick pasta dinner."}],
)
print(message.content)
```

Here `example-resource` stands for the Foundry resource name and `model` holds the deployment name. Foundry also supplies request identifiers in the HTTP response headers, `request-id` and `apim-request-id`, for tracing.